**Can I attach the cache diagnostics option just to the one Claude API request that I suspect is missing the cache?**

That won't work. Cache diagnostics, on platforms that offer it, compares a request with the previous one server-side, and it needs a `diagnostics` object on every request. The first request sends `null`:

```json
"diagnostics": {"previous_message_id": null}
```

Each later request sends the prior response's `id`:

```json
"diagnostics": {"previous_message_id": "<previous response id>"}
```

If the previous request left the object out, you'll typically get `previous_message_not_found`, which means that no comparison was made. The same result typically appears when the previous request ran in another workspace or is too old.